**HR knowledge that Claude applies without a command**

Some HR help in Cowork or Claude Code arrives without the user typing a slash command, because Claude draws on packaged domain knowledge whenever it is relevant. Hiring is covered by `recruiting-pipeline` and `interview-prep`, company policies by `employee-handbook`, and pay by `compensation-benchmarking`. Team structure falls to `org-planning` and workforce data to `people-analytics`. These six packages are the skills of Anthropic's HR Plugin.